**ZDR versus HIPAA for Managed Agents, side by side?**

*Short version please. Both programs, any exceptions.*

Claude Managed Agents, including its beta webhooks feature, is marked "Not eligible" under both data handling programs. They differ only in whether an exception exists.

| Program | Status | Exception |
| --- | --- | --- |
| Zero data retention (ZDR) | Not eligible | Self-hosted Managed Agents under Legacy ZDR |
| HIPAA | Not eligible | None; the status applies to all Managed Agents sub-features |

On the ZDR side, note that sessions are stateful resources whose transcripts persist until you delete them. Self-hosting under Legacy ZDR changes the first row alone, so such a deployment is still not eligible for HIPAA.